**Q: I work in device regulatory affairs. I assume the clinical-trial-protocol skill's checklist expects several predicates for a 510(k), not just one. Correct?**

Correct. The device quality checks in the research step of Anthropic's clinical-trial-protocol skill (healthcare plugin, anthropics/healthcare repository) call for 3-5 predicate devices for a 510(k), or else De Novo or PMA (premarket approval) precedents.

The rest of the device checklist covers the device classification (Class I, II or III), the product code, and the regulatory pathway (510(k), De Novo, PMA or Exempt). It also covers Special Controls if the device is Class II, the clinical data requirements, and an IDE risk determination of SR or NSR (significant or nonsignificant risk) with a rationale.